A real-estate startup is testing listing descriptions with Claude Opus 5 on Amazon Bedrock. The developer copied `anthropic.claude-opus-5` into the request, and the call came back with an HTTP 400:

```text
Invocation of model ID anthropic.claude-opus-5 with on-demand throughput isn’t supported. Retry your request with the ID or ARN of an inference profile that contains this model.
```

The value he copied is the base model ID, with no prefix in front. In most AWS regions, a request to the `bedrock-runtime` endpoint that names a Claude model this way fails with an error like the one above.

He fixes it by sending an inference profile ID, which is a routing prefix, a period and the base ID. Claude Opus 5 takes `global`, `us`, `eu` and `au`, so this works as a replacement:

```text
global.anthropic.claude-opus-5
```

The profile's full ARN is also accepted.